Conflicts checking stays with the practitioner or firm when using Anthropic's litigation-legal plugin (claude-for-legal repository), since matter intake records only what the user declares. Retention policy is likewise left outside: a closed matter is archived, not deleted. Where outputs get written is up to whichever substantive skill produces them, which is told only the active folder. Whether reading across matters is appropriate is not judged either, because the cross-matter flag is simply read and followed. These four exclusions are the stated limits of the `matter-workspace` skill.